**Q: In the Claude Cookbook's long-document summarizer, `chunk_size=2000` means 2,000 tokens, right?**

No, it counts characters. The `chunk_text` function in the Cookbook's summarization guide slices a Python string by index, so by default each piece is a fixed run of 2,000 characters, and the last piece may be shorter:

```python
def chunk_text(text, chunk_size=2000):
    return [text[i : i + chunk_size] for i in range(0, len(text), chunk_size)]

def summarize_long_document(text, max_tokens=8192):
    chunks = chunk_text(text)
```

Calling `chunk_text` is the first thing `summarize_long_document` does, and it passes no size, so the 2,000 default applies. The `max_tokens=8192` argument is separate from the slicing and is handed on to the Claude calls that summarize the chunks and produce the combined summary.